Sometimes a Model Context Protocol (MCP) server wants a prompt template to offer extra context or data while leaving the contents out of the message. The 2026-07-28 specification permits this at MAY strength: the prompt message hands over a URI that the client can fetch. For a Rust file that serves as an application's entry point, the content reads:

```json
{"type": "resource_link", "uri": "file:///project/src/main.rs", "name": "main.rs", "description": "Primary application entry point", "mimeType": "text/x-rust"}
```

This content type is the resource link, written as `resource_link`.